Barcode Generator is a plugin listed on the Claude marketplace at claude.com/marketplace/plugins/barcode-generator. It takes a list of products, or of other things, and turns that list into barcode labels ready to print. The labels carry names and prices along with the barcodes. According to its listing, the printed output can go onto Avery sheets, onto plain paper, or through a label printer, so the plugin covers three kinds of print target.